Teams that need to modernize COBOL programs, legacy Java or C++ code, or monolith web apps can find a plugin for that job in the Claude marketplace on claude.com. Those three kinds of software are given as examples, since the listing offers guided modernization for any legacy codebase. The plugin is named Code Modernization.